`stopToDiagnose`, `stopToDiagnoseVideo`, `releaseMediaStream` and `cleanup` make up the stop and cleanup step of the Zoom Probe SDK lifecycle. In the six-step pattern given by the probe-sdk skill of the partner-built Zoom plugin for Claude, this step is the last, coming after the final report is produced and readiness gates are applied. The skill writes it as follows:

```text
6. Stop/cleanup (`stopToDiagnose`, `stopToDiagnoseVideo`, `releaseMediaStream`, `cleanup`).
```